**The check was cut off before it finished**

A server error that outlives the retries, sustained rate limiting, a network fault, a response the verifier did not expect, or a failed write to the state or `--save` file can each halt verification of the beta Access Transparency transparency log partway. Launching the check once more is the prescribed step, and the `run` command has stored the work it did finish in its state file. Anthropic's `axt-verify` signals this condition with exit status `3`.